**How Claude reads from and acts in outside services**

For Claude to work with your calendar, files, issue tracker, or an internal API, it needs a way to reach that service. The service makes this possible by running an MCP server. Claude's connection to that server is called an MCP connector. Access through it covers more than reading: Claude can retrieve information from the service and take actions there.